To break daily artifact-creation activity down further than artifact type and shared status, a caller of the Claude platform's organization Analytics API sets the `group_by[]` parameter, for example:

```
group_by[]=product
```

The other accepted dimensions are `user_id` and `rbac_group_id`. Grouping splits every `AnalyticsArtifactActivity` row by the flat group keys, and each resulting count covers only its own cut. The type that lists these three dimensions is `AnalyticsArtifactGroupBy`.